**Q: Quick reference, please: main fields and Go types on the request struct for a Claude message?**

The struct is `anthropic.MessageNewParams` in the Anthropic Go SDK. Its fields include:

| Field | Type or example value |
| --- | --- |
| `Model` | a constant such as `anthropic.ModelClaudeOpus5_6` |
| `MaxTokens` | a number such as `1024` |
| `Messages` | `[]anthropic.MessageParam` |
| `System` | `[]anthropic.TextBlockParam` |
| `Tools` | `[]anthropic.ToolUnionParam` |

`Messages` holds the conversation turns, `System` holds the system prompt, and `Tools` holds the tool definitions. All three are slices, each with its own element type.

```go
params := anthropic.MessageNewParams{
	Model:     anthropic.ModelClaudeOpus5_6,
	MaxTokens: 1024,
	Messages:  messages,
	Tools:     tools,
}
```

Always set `MaxTokens`. The SDK doesn't check required fields and sends an unset `MaxTokens` as `0`, which the API can accept and return no output.